**Isn't MCP in Claude Code a terminal-only thing? I mostly use the desktop app and VS Code.**

No. The `claude mcp` CLI commands are one way to set up MCP (Model Context Protocol) servers, the servers that give Claude Code external tools like issue-tracker search or browser control, but every Claude Code surface can connect to them.

In the Claude Code desktop app, you add servers through the Connectors UI. VS Code can connect to MCP servers as well, and so can cloud sessions. One naming caution: the Claude Code desktop app is not the Claude Desktop chat app, which is a separate app with its own configuration file, `claude_desktop_config.json`.